Halfway through a migration job, Dmitri wants his agent to stop running without prompts. He already changes settings on the live session with the TypeScript Agent SDK's `applyFlagSettings()`, so he passed it the `permissions.defaultMode` key. The agent carried on in the mode it had before.

That key doesn't move a live session. When `permissions.defaultMode` is passed to `applyFlagSettings()`, the running session keeps its permission mode. The way to change the mode mid-session is the dedicated `Query` method `setPermissionMode()`.

```typescript
const q = query({ prompt: messageStream });
await q.setPermissionMode("default");
```

`applyFlagSettings()` remains the right tool for `permissions` rules, which have no dedicated setter and apply on the next turn. Both methods are only available in streaming input mode, and `applyFlagSettings()` exists only in the TypeScript SDK.